**Pull request description: move the summarizer from Claude Opus 4.8 to Claude Opus 5.6**

*What this changes.* The summarizer calls the Messages API on the Claude API through an internal gateway. The configured model ID becomes:

```diff
- claude-opus-4-8
+ claude-opus-5-6
```

Reviewers should not look for a dated variant. `claude-opus-5-6` is a fixed ID: it has no date suffix and no separate alias.

*Why the change is larger than one line.* A request that Claude Opus 4.8 accepts can come back as a 400 error from Claude Opus 5.6 when nothing but the ID has been swapped. Among the differences from Opus 4.8 (the same ones apply from Claude Opus 4.7), Claude Opus 5.6 always has thinking on, does not let a request force a tool call, and defaults to a lower effort. The forced tool call is therefore gone: `tool_choice` now uses the type `auto`, and the prompt asks for the tool. The per-token price is lower than on Opus 4.8.

*SDK.* We refer to models through SDK constants, and the constant for Claude Opus 5.6 requires the latest SDK version. For us that update crosses a major version, so this branch also migrates to API version `2026-10-21`. A service whose update stays within its current major version does not trigger that second step.

*Gateway.* Our gateway adapts each request according to the model ID. A release that does not recognize `claude-opus-5-6` might refuse the ID outright, or it might attach settings that Claude Opus 5.6 rejects. Merging is blocked until the gateway owners confirm that the deployed release knows the ID.